**Supporting-file reads for an active MCP skill**

Supporting files are the files in a skill other than `SKILL.md`, such as `references/checklist.md`. In the Model Context Protocol (MCP) Skills extension, while a skill with a manifest is active and the model asks for one, the host first resolves the URI within the retained manifest, the file list kept from loading. It fetches the file with `resources/read` and verifies byte size and digest. Only then does it pass the content to the model, with its server origin.